Admin API access on Claude Platform, and with it the Rate Limits API, depends on the kind of account. Organizations on the claude.ai Team plan don't have it. An individual Claude Console account can't create an Admin API key and must first set up an organization on the Organization settings page at `platform.claude.com/settings/organization`. A company that already has a Claude Console organization can use the Admin API with that organization.